**Q: My plan is to write one giant custom skill for Claude that covers everything my team does: reports, emails, decks, the lot. Good idea?**

I'd split it up. The best custom skills for Claude stay focused on a single workflow instead of trying to do everything. A skill for applying brand guidelines to presentations and documents is about the right scope.

As you write each one, check it against these traits of a strong skill:

- It solves a specific task that you repeat.
- Its instructions are clear enough for Claude to follow.
- It includes examples where they help.
- It defines when it should be used.
- It covers one workflow.

For your team, that points to separate skills for the distinct, repeatable tasks, each stating when it applies.